Only 25-50% of run-rate synergies, meaning their full ongoing level, often arrive in Year 1 of a deal. A merger model that counted the full amount from the first year would in those cases overstate early synergies, which is why the phase-in schedule is treated as critical. The figure and the warning come from the merger-model skill in the investment-banking plugin of Anthropic's anthropics/financial-services repository.